A sales engineer gives Claude the name of an older part and expects it to fetch the model from the team's Fusion hub by itself while he works on something else.

The Claude for Manufacturing plugin has him open the model himself. According to its `adapt-prior-model.md`, which covers reusing an existing model to make a new one, Fusion has no file-only path: the prior model must be open in the desktop app. Claude is told to ask the user to open it. Opening it from the hub by script is not verified on this connector, and the file says not to rely on it.

He therefore opens the model in Fusion's desktop app, and the procedure begins with a read-only look at it. In `rfq-to-quote` path B, a model the user cannot open sends that quote line to C2, built from the drawing.